The id passed to `registerCommandNetworkLists` in Anthropic Sandbox Runtime (srt), the method that attaches a network allow list to one invocation, is subject to two limits. Like every attribution key in srt, it counts only for its first 100 characters. It should also be ASCII. The id reaches the proxy through the proxy username, which holds 255 bytes, and a list registered under a non-ASCII id whose encoded form is too large for that space is accepted at registration but never applies.